**Q: So one of our people copied a colleague's artifact, and the compliance record has two artifact IDs in it. Which is the original, and did the original get changed?**

The original is untouched. The Compliance API activity `claude_artifact_duplicated`, returned by `GET /v1/compliance/activities`, records that a user duplicated an artifact they could view into a new artifact that they own. The `actor` is the user who made the copy.

`source_claude_artifact_id` is the artifact that was copied, meaning your colleague's. `claude_artifact_id` is the new one, owned by the actor and independent of the original. A third field, `source_claude_artifact_version_id`, names the version that was copied. It is optional and may be null.